Elena, the IT coordinator at a theater company, has a ticket to fix one entry in a non-public phone listing and drop another, but her first attempt passed a user ID in the path. In the Zoom Phone API, a private directory member is identified by extension ID.

```
GET    /phone/private_directory/members                 listPrivateDirectoryMembers
POST   /phone/private_directory/members                 addMembersToAPrivateDirectory
PATCH  /phone/private_directory/members/{extensionId}   updateAPrivateDirectoryMember
DELETE /phone/private_directory/members/{extensionId}   removeAMemberFromAPrivateDirectory
```

GET on the collection path lists private directory members, and POST on the same path adds members. For her ticket, Elena sends PATCH to update one member and DELETE to remove the other, each with an `extensionId` in the path. These four operations make up the whole Private Directory tag in the Zoom Phone reference of the Zoom plugin in Anthropic's knowledge-work-plugins repository.